Market analyst Hye-jin likes how widely her research agent searches, but one advertising site keeps appearing among the results. She wants that site gone and everything else left open.

Her agent is a Managed Agents agent on Amazon Bedrock, managed through the Anthropic Terraform provider's `anthropic_beta_bedrock_agent` resource. The answer is `blocked_domains`, a list of strings in the `web_search` block under `tools.agent_toolset_20260401.configs`. Web search never returns a result whose host is a listed domain or a subdomain of one.

```terraform
web_search = {
  blocked_domains = ["ads.example.com"]
}
```

This entry removes `ads.example.com` along with its subdomains. Hye-jin has to choose between excluding sites and naming the permitted ones: `blocked_domains` cannot be combined with `allowed_domains`, the list that restricts results to the domains it names.